# Decision guide: what does a mid-conversation change cost in the Claude API prompt cache?

Prompt caching in the Claude API stores three successive parts of a request prefix: tools, then system, then messages. Before varying a request between turns, check which parts the change invalidates.

| Planned change | Caches invalidated |
| --- | --- |
| Switch web search or citations on or off | System and messages |
| Set a different `tool_choice` | Messages |
| Set a different `disable_parallel_tool_use` | Messages |
| Go from images present to absent, or the reverse | Messages |
| Alter thinking parameters | Always messages; also tools and system on models that render the thinking configuration ahead of them |
| Alter `output_config.effort` | Possibly messages; on some models, tools and system as well |

**If you need to steer tool selection,** changing `tool_choice` invalidates the messages cache. Consider putting `cache_control` breakpoints earlier than the point where the value varies.

**If you want to spell out the effort level,** sending the default value explicitly is treated the same as leaving the field out. A change to another level is what can invalidate caches.

**If you want to adjust thinking,** expect to lose the messages cache on every model. Whether the loss extends to tools and system depends on where the model renders its thinking configuration.

**If you want more tools later in the conversation,** use `defer_loading` together with tool search. Begin with a few always-loaded, cached tools and let Claude discover the deferred ones as the need arises. The cache hit stays the same from turn to turn. For strict mode tools on Claude 5.5 and earlier models, grammar caching holds too, because the grammar always comes from the full tool list whichever tools are deferred.